A second, unintended Claude API request appears when C# code loops over a stream and afterward aggregates it, since every pass over a `CreateStreaming` result sends its own request. Code that skips event handling avoids this by using only `.Aggregate()`. Code that needs events too should gather them during its single loop, which is the job of `.CollectAsync(aggregator)`.

```csharp
var aggregator = new MessageContentAggregator();
await foreach (RawMessageStreamEvent e in client.Messages.CreateStreaming(parameters).CollectAsync(aggregator))
{
    // handle e in this one pass
}
Message message = aggregator.Message();
```